Waiting does not help a vinyl-record appraisal tool whose run stopped at its first web lookup. The agent's settings were accepted when it was created, yet the event stream shows `session.error` and nothing follows.

Claude Managed Agents checks a `web_search` or `web_fetch` config a second time, when the session first initializes the tool. If a previously accepted setting is no longer valid, the session emits `session.error` and goes `idle`. It does not retry, so the application has to act. Recovery takes three steps:

1. Send a session tools update with the corrected setting, for example an `allowed_domains` list without the entry that became invalid.
2. Update the agent with the same correction, so that new sessions get the fix.
3. Send a new `user.message` to continue the work.

Leaving out step 2 repairs this one session while later sessions still start from the invalid setting.